The `container_upload` content block in a Claude API beta Messages response (`POST /v1/messages`) is the response model for a file uploaded to the container. It is a small block: apart from `type`, whose value is `container_upload`, its one field is `file_id`, a string that identifies the uploaded file.

```json
{
  "type": "container_upload",
  "file_id": "<file id>"
}
```